Finding the ARN of the IAM role recorded as a Claude Managed Agents agent's execution principal means reading a String named `role_arn`, nested under `aws_role`. Beside `aws_role` sits one other nested attribute, `service_account`, whose schema lists no fields. Both belong to `items.execution_identity` in the `anthropic_beta_agents` data source of the public beta Anthropic Terraform provider.

```hcl
data "anthropic_beta_agents" "agents" {}

output "first_aws_role" {
  value = data.anthropic_beta_agents.agents.items[0].execution_identity.aws_role
}
```